Reconstructing a calendar of Cowork scheduled task runs from the Claude Enterprise Compliance API's remote session list can go wrong. Some cloud runs open a fresh session, but others pick up a session that already exists. A session continued this way still shows the moment it began, and the task ID recorded on it is unaffected. Neither `created_at` nor `scheduled_task_id` changes for a continuing run, so `created_at` is unreliable as a run time.